**Q: I've told agents to "double-check your findings" before and watched that step get skipped. Why would a review step in a Claude Code dynamic workflow be any more dependable?**

The difference is that code enforces the plan. "Double-check your findings" is only an instruction, and under context pressure it can be dropped. In a dynamic workflow, Claude writes a JavaScript orchestration script, and the Workflow tool's runtime executes it. The order of steps is the script's control flow.

Consider a fact-check with verifier agents followed by a skeptic pass, in which further agents try to refute each confirmed verdict. The skeptics run after the verifiers because the script sequences them that way. At no point does the run rely on Claude remembering that it was asked to do the check.